The Connectors Directory lists the connectors available for linking Claude to outside apps and services. Each connector has its own page that details its use cases, its read/write capabilities and its availability. The directory can be browsed on Claude, Claude Desktop and Claude for iOS and Android. It is not the only route: users can also add custom connectors or connect to any service that supports the open standard MCP.